All 12 claude-for-legal plugins share one set of company details: name, industry, jurisdictions, practice setting and stage. An edit to any of these therefore reaches beyond IP work, and Claude is instructed to tell the user so. The new value goes into `~/.claude/plugins/config/claude-for-legal/company-profile.md`, the shared company profile. This instruction is part of `/ip-legal:customize`, the skill in Anthropic's ip-legal plugin for adjusting an existing practice profile.